A sales engineer left a laptop on a train, and Dimitri, who runs IT support, wants her logged out of Claude on every device. She still works at the company, so her membership must stay.

The Claude API's Sign Out User endpoint, part of the beta Organization endpoints, does this:

```
POST /v1/organizations/users/{user_id}/sign_out
```

It signs the member out of Claude everywhere and leaves them in the organization. Her sign-in sessions end, and her trusted devices are removed.

Dimitri should warn her about how far this reaches. The effect is not confined to his company: sessions and trusted devices are cleared wherever she uses Claude, which includes other organizations she belongs to and any individual plan. Had he wanted her out of the organization altogether, the call would be Remove User, `DELETE /v1/organizations/users/{user_id}`.